**Do I need separate file patterns for backslash paths or uppercase extensions?**

I've run plugin marketplaces for a while and I'm now writing rules so Claude Code suggests a plugin by file type.

One pattern covers both cases with the `filesRead` signal. It lives under `relevance.signals` in the plugin's `marketplace.json` entry and holds an array of glob patterns, matched against the paths of files Claude has read this session. Matching is forward-slash normalized and case-insensitive.

```json
"signals": { "filesRead": ["**/*.tf"] }
```

The field accepts at most 10 patterns of 256 characters each, and going over invalidates the plugin entry.